**Confirmed there's no mark. What next, and what if marking doesn't help?**

*I've re-read the user profile without `user-profiles-` betas and checked `policy_attestations` with the `platform-efs-attestation-2026-11-05` beta. The customer has no EFS status and no mark, though we did find them eligible.*

Create and mark the user profile for that customer. This step applies when the customer has no mark and you found them eligible for Enterprise Frontier Safeguards (EFS). It doesn't apply to a customer who applies to Anthropic directly.

Check which profile you are marking: don't mark a user profile that stands for your whole application.

Afterward, read the status in `programs.efs` (`Programs.Efs` in C# and Go). If it is still `null` for a marked customer, ask your Anthropic account team.